Before letting her team use auto mode in Claude Code, a staff engineer named Farah raises a question in review. If an action is blocked for the main agent, could it still slip through when the work is handed to a subagent, one of the helper agents that Claude Code spawns?

Anthropic's changelog describes a gap of this kind and its fix. Claude Code 2.1.178 improved auto mode so that subagent spawns are evaluated by the classifier before launch. The classifier is the part of auto mode that reviews actions, and this change closed a gap where a subagent could request a blocked action without review. The timing matters: the evaluation happens before the subagent starts, at the point of spawning. Farah can ask her team to run 2.1.178 or later so that their sessions include this check.